**Q: I'm creating a self-hosted environment for Claude Managed Agents and can't find where to pick the model. Are only some models allowed?**

You can't find it there because the model belongs to the agent, not the environment. Configure the model on the agent, and then create sessions that pair that agent with your `self_hosted` environment, the environment type whose tool calls run on your own infrastructure.

Self-hosting the sandbox doesn't narrow your choice. Self-hosted sandboxes, which are in beta, work with every Claude model available in Managed Agents, including `claude-opus-5-6`, `claude-sonnet-5-6`, and `claude-haiku-5-5`. In the Python SDK, creating the environment involves no model at all:

```python
client = anthropic.Anthropic()

environment = client.beta.environments.create(
    name="self-hosted", config={"type": "self_hosted"}
)
```